**`SpendLimitIncreaseRequest` object**

`SpendLimitIncreaseRequest` is the object that the Claude API's Get Spend Limit Increase Request endpoint returns from `GET /v1/organizations/spend_limit_increase_requests/{spend_limit_increase_request_id}`. In the example 200 response it has ten top-level fields: `id`, `actor`, `created_at`, `period`, `resolution`, `resolved_at`, `resolved_by`, `spend_summary`, `status` and `type`. The last of these holds the name of the kind of object in snake case:

```json
"type": "spend_limit_increase_request"
```